Month-end reconciliation at a furniture retailer runs through a Claude API agent that reads one ledger export after another. An engineer reasons that wiping old exports from the conversation means fewer tokens and a smaller invoice.

The feature he has in mind is context editing, which clears old tool uses or thinking on the server. It is a tool for freeing room in the context window and should not be picked as a savings lever. Every clearing pass rewrites the cached conversation, which works against prompt caching. In the run Anthropic measured for its platform documentation, context editing cost more than it saved.

The right reason to enable it is a session that is running out of window space. In that case he should set the trigger high so clears stay infrequent, and clear in a few large batches instead of on every turn.